**Building a settings dropdown for effort on Claude Opus 5.6. Which values go in it, which should be preselected, and where does the choice go in Python?**

List five values: `low`, `medium`, `high`, `xhigh` and `max`. Preselect `medium` if you want to mirror the API, since that's the level Claude Opus 5.6 uses by default. The effort level controls how much the model thinks.

In the Python SDK, the chosen value goes under the `effort` key of `output_config` on `client.messages.create`:

```python
client = anthropic.Anthropic()

response = client.messages.create(
    model="claude-opus-5-6",
    max_tokens=16000,
    messages=[{"role": "user", "content": "Compare two database indexing strategies"}],
    output_config={"effort": "medium"},
)
```

Replace `"medium"` with whichever of the five values the user picks.